Forty new hires start next month at a subsidiary, and the HR systems engineer wants a script that sets them up for phone service in one pass and gives each a calling plan. The subsidiary is a Zoom sub account, so the relevant permission is the classic OAuth scope `phone:master`, which views and manages all sub accounts' Zoom Phone information.

According to `classic-scopes.md` in the Zoom plugin of Anthropic's knowledge-work-plugins repository, the scope includes Batch add users and Update multiple users' properties in batch for bulk work. For plans, it includes List calling plans, Assign calling plan to a user, Update user's calling plan and Unassign user's calling plan, so the same permission serves arrivals, changes and departures. If the office also needs shared spaces covered, Assign calling plans to a common area and Assign calling plans to a Zoom Room are on the list too.